**Annotated bookmarks: four links to keep beside a Claude Sonnet 5.5 project**

A developer starting work with Claude Sonnet 5.5 (`claude-sonnet-5-5` on the Claude API, a legacy model that is still available) can save these four addresses. Each note says what the link holds and when to open it.

**https://www.anthropic.com/document/claude-sonnet-5-5-system-card**
This is the system card, hosted on anthropic.com. It records two kinds of material about Claude Sonnet 5.5: the safety evaluations of the model, and the decisions made about deploying it. Open it when a colleague asks how the model was evaluated for safety.

**https://platform.claude.com/docs/en/release-notes/system-prompts/claude-sonnet-5-5**
The name is close to "system card", but the content is different. This link shows the system prompt that Claude Sonnet 5.5 uses on claude.ai and in the Claude apps. As the path indicates, it is filed among the system prompts in the Claude Platform release notes, which makes it easy to miss when browsing by feature.

**https://platform.claude.com/docs/en/about-claude/models/model-ids-and-versions**
Titled "Model IDs and versioning", this page explains how model IDs work, how aliases work and how pinned snapshots work. All three topics share the one page. Read it before settling on the model string that goes into a configuration file.

**https://platform.claude.com/docs/en/about-claude/pricing**
Cost estimates start here. The price list includes the discount for batched requests and the rates for prompt caching, so both can be found without leaving the page. On Claude Sonnet 5.5, Batch API requests get a 50% discount on input and output, and a cache read costs $0.10 per million tokens. Cache read prices differ by model, so that figure should not be carried over to another model without a lookup.